Controlling which models appear in the Claude Office add-in's picker was once done with two keys, `disabled_models` and `additional_models`, both now retired. Their replacement is a single override, `available_models`. An admin writes out the complete set of backend models users should keep, because anything missing from the list will not be shown, and the picker follows the list's order. An empty value, or no value, means no change to the picker.

```bash
available_models='claude-opus-4-8,claude-sonnet-5'
```